Checking how a phone voice agent performs before launch is one of the jobs Claude can take on in a Vapi account. Claude creates simulations, runs them against the agent, and then reviews what came out of them. The Claude marketplace listing that describes this under the label "Test before going live" is the one for Vapi MCP, the connector for Vapi's voice AI agent platform.